**I updated my agent's system prompt ten minutes ago, but a session that's been going for an hour hasn't picked it up. Bug in Claude Managed Agents?**

That is the intended behavior. In Claude Managed Agents (beta), an update that changes an agent bumps its version, and sessions already running keep the version they were pinned to at creation. Your hour-old session was created before the edit, so it stays on the earlier config.

New sessions get the latest version, new prompt included, unless they pin a version explicitly. If a freshly created session also lacks the change, look at how its `agent` field is written. The string form, `agent: "agent_abc123"`, uses the latest version, while `{type: "agent", id, version}` uses the version you named.